Enabling models too early is the mistake to avoid when finishing Enterprise Frontier Safeguards (EFS, in beta) setup on Claude Models on Google Cloud (Google managed). Google has to enroll the project first, and word that it has done so comes in the form of a confirmation. After it arrives, the platform switches on `aiplatform.googleapis.com`, enables its chosen models in Model Garden and holds off on requests for 15 minutes. Both the enrollment request and that confirmation run through the platform's Anthropic account team.